Waiting for a first token happens once per call, not once per task, so a multi-turn agent on the Claude API repeats that wait, called time to first token (TTFT), on every turn it takes. The call count often ends up outweighing the other contributors to latency. Reducing how many calls a task needs, and arranging for calls to overlap, is the work grouped under agent-loop efficiency.